"Sleep for an hour, then hope" is how a board game publisher's developer describes the script that waits for Claude to finish rewording hundreds of rule cards in the background. The fixed pause wastes time when the job ends early and can fall short when it runs long.

With Claude's Message Batches API, most batches complete within 1 hour and the maximum is 24 hours, so the script should ask rather than guess. The TypeScript SDK fetches a batch's current state with `client.messages.batches.retrieve`. Polling means repeating that call, for example every 60 seconds, until `processing_status` equals `"ended"`:

```typescript
let batch;
while (true) {
  batch = await client.messages.batches.retrieve(messageBatch.id);
  if (batch.processing_status === "ended") break;
  await new Promise((resolve) => setTimeout(resolve, 60_000));
}
```

Here `messageBatch` is the object that was returned when the batch was created. After the loop exits, the script reads the results.